School-bus routing suggestions come from an agent on the Claude API, and its developer restructured the loop one afternoon to speed it up. The project has no set of test cases, so he can't say whether routes got worse, and he hasn't timed it either. No latency change is free of risk. A change to the agent loop can add seconds as well as remove them, caching's gain can be too small to see, and a display setting can delay the first text.

A change is a win only when an eval, a repeatable check of answer quality, shows quality held and a measurement shows the wait fell. For a project without one, this command builds it:

```
/claude-api build-eval
```

Until the eval exists, his loop change is a proposal, and any timings he takes are labeled "quality not checked".